Reading and sending email from a dedicated inbox, keeping email threads in order, carrying on text and iMessage conversations, and looking back over call history and transcripts are tasks an AI assistant can take on with one Claude marketplace plugin. Its listing describes the inbox and the conversations as the assistant's own. The plugin is called Inkbox.